Nothing in Claude Console switches on the Compliance API for a Console organization that is linked to a parent and lacks EFS. Its options are a request to the person who manages the parent organization or a message to its account team. Other linked Console organizations bypass the standard setup steps altogether, because terms they accepted have already turned the Compliance API on. Those are the Enterprise Frontier Safeguards (EFS) and Enterprise Data Controls terms.